**Which imports does Claude streaming code need in Java?**

Four roles have to be filled when streaming with the Anthropic Java SDK: something holds the open stream, something represents each event, something collects the events, and something represents the completed reply. In that order, the fully qualified names are `com.anthropic.core.http.StreamResponse`, `com.anthropic.models.messages.RawMessageStreamEvent`, `com.anthropic.helpers.MessageAccumulator` and `com.anthropic.models.messages.Message`. Note that the stream holder and the collector each live outside the `models.messages` package.

```java
import com.anthropic.core.http.StreamResponse;                // open stream
import com.anthropic.models.messages.RawMessageStreamEvent;   // each event
import com.anthropic.helpers.MessageAccumulator;              // collector
import com.anthropic.models.messages.Message;                 // completed reply
```